**Troubleshooting: Claude Tag domain and credential changes**

These entries concern the Claude Tag API (beta, Claude Enterprise organizations only). Domain entries are the allow and block rules inside a Claude Tag Bundle that control which hosts Claude can reach.

**Adding a credential returns `credential_host_restricted`.**
Look for a block entry. This error comes back when any of your Bundles blocks the credential's host on port 443, so search all of them, not just the Bundle that you're editing. A block entry covers every port by default. An older credential for the same host may still behave differently, since existing credentials are governed by the order of precedence: a channel's Bundles come ahead of its workspace's, and a block entry wins at the same level.

**No domain entry can be added or updated.**
The restriction may apply to the whole organization. Some organizations can't add or update entries, and those that store data outside the US are among them.

**One Bundle can't be changed, while others can.**
A subset of Bundles is off limits to the API and changes only in claude.ai. Check whether this is the Bundle attached by an on-call setup, which belongs to that group, and make the edit in claude.ai.

**An entry exists but seems to have no effect.**
Entries are enforced by Agent Proxy, Claude Tag's network layer. If the channel uses a self-hosted environment (the sandbox that Claude works in), its traffic might not pass through Agent Proxy. Also confirm that the Bundle is attached to the channel or workspace in question.